# How to Test an Orchestration Agent's System Prompt

An orchestration agent coordinates multiple tools or steps. The plugin-dev plugin for Claude Code plugin authors supplies both a template for such agents and a testing method in its system prompt design guide, part of the agent-development skill. The two can be applied together as follows.

**Step 1: Test completeness.** Ask whether the agent could handle each of these from the system prompt alone: typical task execution, the edge cases the prompt mentions, error scenarios, unclear requirements, large or complex inputs, and empty or missing inputs. The orchestration template mentions these edge cases:

```markdown
**Edge Cases:**
- Phase failure: Attempt retry, then report and stop
- Missing dependencies: Request from user
- Timeout: Report partial completion
```

A failed phase therefore leads to a retry followed by a report and a halt, absent dependencies are requested from the user, and a timed-out run is reported as partially complete.

**Step 2: Test clarity.** Read the prompt and ask four questions. Can another developer understand what the agent does? Are the process steps clear and actionable? Is the output format unambiguous? Are the quality standards measurable? For the last two questions, the orchestration template supplies what to examine. Its output is a "Workflow Execution Report" with Completed Phases, Results and, if applicable, Next Steps. Its standards require that every phase completes successfully, that errors are handled gracefully, that the user is told of progress and that the final state is verified.

**Step 3: Iterate on the results.** After testing the agent, find where it struggled, add the guidance that the prompt lacked, clarify any ambiguous instructions, write process steps for edge cases, and then re-test.